**What does the Claude for Open Source Program actually give you?**

It gives you 6 months of Claude Max 20x at no cost. Anthropic describes the Claude for Open Source Program as its way of saying thank you to open-source contributors, the people it credits with keeping the ecosystem running. The subscription comes through an application: contributors apply to the program to receive it. The free period is fixed at six months, and the complimentary subscription ends when that period is over. The program names five kinds of contributors who should apply, and it also invites people who maintain something the ecosystem quietly depends on, even if they don't quite fit those five.